**I'm writing an MCP server that emits events. My plan was to mint a fresh random ID for every event I send out. Any reason not to?**

Yes, if your upstream already has a stable identifier. In the MCP Events extension (SEP-3415, created 2026-10-05, Final), the server assigns `eventId`, and it SHOULD be the upstream system's stable identifier. The reason is client-side deduplication: the same upstream event can reach a client by two paths, such as a webhook emit and a poll backfill, and both deliveries have to collapse into one. A new ID on each send would make them look like different events. A server SDK generates an `eventId` only when you, the author, supply none.